**Q: Isn't URL mode elicitation just the new way for an MCP client to log in to an MCP server?**

It isn't. The Model Context Protocol proposal SEP-1036 (2025-07-22) calls URL elicitation fundamentally different from MCP authorization, and the two solve separate problems.

MCP authorization directly handles the MCP client's access to the MCP server. URL mode elicitation, where the server sends the user to a URL in their browser, plays no part in granting that access. A server uses it when the server itself needs to obtain sensitive information or third-party authorization on behalf of the user, for example permission to reach the user's GitHub repositories. This describes the design as accepted in SEP-1036, which is Final, and the current MCP specification is authoritative for later changes.